**Products that let customers prompt the model can't yet get CVP approval**

If customers of a security product can type their own prompts to the model, the vendor can't currently get that product approved for external use under Anthropic's program for verified security professionals. The same holds for any customer-facing product that is neither a managed service nor a constrained product. The Cyber Verification Program (CVP) labels this category unconstrained product, and its status is not yet available. Serving customers without explicit approval violates the CVP terms.